**I manage a big subscriber list and I'm sizing up Migma for Claude. What tools does it have for contacts, segments and tags?**

Migma, the email marketing plugin on the Claude marketplace, lists eight tools in this area. Four concern contacts: `migma_add_contact`, `migma_bulk_import_contacts`, `migma_create_contact_import` and `migma_batch_delete_contacts_by_email`. Segments, which are groups within your audience, have a matching pair, `migma_create_segment` and `migma_delete_segment`. Tags have a pair too, `migma_create_tag` and `migma_delete_tag`. Going by the names, the set covers adding a contact, importing contacts in bulk, deleting contacts in batches by email address, and creating or removing segments and tags.